A developer who starts on the Claude API and later works through Claude Platform on AWS finds the same availability for running agent tools on their own hosts. In both places the status is beta and the coverage is all models. The API that delivers this capability is the Managed Agents API, and the feature's name is self-hosted sandboxes. It requires the `managed-agents-2026-04-01` beta header.